Newly hired as the only lawyer at a software startup, a general counsel has installed Anthropic's corporate-legal plugin from the claude-for-legal GitHub repository. He wants help writing up what the directors decided, but he does not know what to say to get it started.

The plugin's board-minutes skill, which drafts board or committee meeting minutes in a company's house format, lists its triggers. Any of these five phrases invokes it:

- "board minutes"
- "draft minutes"
- "upcoming board meeting"
- "committee minutes"
- "written consent"

There is also a trigger that needs no phrase: calendar detection of an upcoming board or committee event. "written consent" is among the triggers, and the skill does handle written consents in lieu of meetings as well as minutes.